Searching too often with the Claude Messages API's web search tool can run into two separate ceilings. One is a cap on the tool definition, such as five searches in a turn, with failed searches counting toward it:

```json
{"type": "web_search_20250305", "name": "web_search", "max_uses": 5}
```

A direct search past that cap produces the error code `max_uses_exceeded`, while going over from code execution ends that run with an error. The other ceiling is the rate limit, and exceeding it produces `too_many_requests`. Either code appears in the `web_search_tool_result` block, under an HTTP 200 status.